**Credentials for organization management**

*Terse one: scripting org management against the Admin API. Which credentials do I look into?*

Look at Admin API keys and tokens. They are the credentials topic for managing an organization through the Admin API, and the same holds if you manage it through the Compliance API.

This is a separate question from how your code authenticates when it calls Claude. For calling Claude through the Claude API, the method depends on where the code runs: `ant auth login` on your own computer, Workload Identity Federation in CI or on a server with an identity provider, and other methods such as App Attest or a Developer API key elsewhere. For the organization-management script, start from Admin API keys and tokens.